**Lab exercise: tallying stream events with both Anthropic Python SDK clients**

In this exercise you count the kinds of events that the Claude API sends during a streamed response. Set the `ANTHROPIC_API_KEY` environment variable beforehand. The SDK uses its value as the default key, which is why neither client below receives an `api_key`.

*Part 1: synchronous.* Passing `stream=True` changes what `client.messages.create(...)` gives back. You get an iterable of Server-Sent Events (SSE), the messages that the server pushes while the response is produced, and every event has a `type` attribute.

```python
from collections import Counter
from anthropic import Anthropic

client = Anthropic()
stream = client.messages.create(
    max_tokens=1024,
    messages=[{"role": "user", "content": "Describe a lighthouse."}],
    model="claude-opus-5-6",
    stream=True,
)
tally = Counter()
for event in stream:
    tally[event.type] += 1
print(tally)
```

*Part 2: asynchronous.* The `anthropic` package pairs `Anthropic` with `AsyncAnthropic`. The arguments `model`, `max_tokens` and `messages` carry over unchanged. The call is now awaited in a coroutine, and the loop becomes `async for`.

```python
import asyncio
from collections import Counter
from anthropic import AsyncAnthropic

client = AsyncAnthropic()


async def main() -> None:
    stream = await client.messages.create(
        max_tokens=1024,
        messages=[{"role": "user", "content": "Describe a lighthouse."}],
        model="claude-opus-5-6",
        stream=True,
    )
    tally = Counter()
    async for event in stream:
        tally[event.type] += 1
    print(tally)


asyncio.run(main())
```

*Discussion question: why not use `client.messages.stream(...)` here?* That helper offers accumulation and SDK-specific events, but a tally has no use for an assembled reply. The lower-level `stream=True` form hands over the events alone and builds no final message object, so it takes less memory.